Tutors at a language school need to begin their scheduled lessons from a phone rather than a laptop, and the engineer building their app has so far only handled students joining. Starting a session is a different flow. The Zoom plugin, a partner-built Claude plugin in Anthropic's knowledge-work-plugins repository, covers it in its React Native Meeting SDK reference as the mobile host operations app scenario.

In that scenario an authenticated operator, here the signed-in tutor, starts scheduled sessions from mobile. The backend retrieves the host ZAK, a Zoom token for the host, through Zoom APIs. The app then calls `startMeeting` with `zoomAccessToken`. The engineer therefore needs a server step that fetches the host ZAK and an app call to `startMeeting`, whereas the plugin's attendee scenario uses `joinMeeting`.